A user whose admin manages plugins may find that a marketing add-on hasn't been made available yet. That doesn't block a campaign brief in Claude Cowork: an ordinary prompt asking Claude to turn strategy notes into a formatted brief and a short kickoff deck works on its own. The step that can be skipped is adding the Marketing plugin, which supplies the /campaign-plan command.